**Priority Tier and Claude Opus 5.6**

Priority Tier is not supported on Claude Opus 5.6. The gap matters to organizations that hold a Priority Tier commitment and are migrating from Claude Opus 4.8, 4.7, 4.6, 4.5 or 4.1. Such an organization needs to plan its capacity for Claude Opus 5.6 separately, since the model can't run on that tier.